Following screenshots and instructions written for the Claude Console, an administrator at an online-learning company keeps looking for matching screens in her setup, which runs Claude through Google Cloud's Agent Platform. She wants to understand how storage and keys are handled for the company's quiz generator.

The mismatch has a simple cause. Her company is adopting Enterprise Frontier Safeguards (EFS), the beta feature that keeps encrypted copies of covered prompts and responses in Cloud Storage buckets in the customer's project, and Anthropic's other EFS pages describe the Claude Console. For Agent Platform, questions about storage, keys, Transcripts and Safety Cases go to the Anthropic account team, the same people who provide access and the setup guide. She can gather her questions on those four topics into the request she sends them. Without an account team, the contact is the Anthropic sales team.